**Q: I'm on 0.6.0 of the Anthropic PHP SDK, which already has a Bedrock client. That includes Bedrock Mantle, right?**

The two were added in different releases. The Bedrock client arrived in version 0.6.0 of the Anthropic PHP SDK (anthropic-sdk-php) on 2026-02-19. The Bedrock Mantle client was created later, in version 0.11.0, released on 2026-04-07, so you need at least 0.11.0 for it.

Two later releases changed the Mantle client. Version 0.15.0 (2026-04-14) made it use an auth header, and version 1.24.0 (2026-12-21) added beta to both the Bedrock Mantle and Foundry clients.